A permission prompt can appear in Claude Code's `bypassPermissions` mode for a Bash command that runs a subshell or changes directory several times, although every path it names is inside the working directories. The shell parser can't trace such a command, and untraceable commands prompt when `permissions.blockReadsOutsideWorkingDirectories` is on. That setting, which requires v2.1.257 or later, stops file-tool reads beyond the working directories. The exception is a command running in the sandbox while the sandbox enforces the block, which skips this prompt.